**The terminal and the Code tab start on different models**

In the terminal, Claude Code gives the managed `model` value precedence over the organization default model. New local sessions in Claude Desktop's Code tab behave differently while the organization default overrides user selection: they begin on the default, provided it's selectable for that user. An administrator who wants users to decide for themselves must, besides dropping the `model` key, switch off the override, both at **Organization settings > Models** and in every custom role that has a default of its own. The override is labeled **Always start with the default model and effort level**.